At a software consultancy on a Claude Enterprise plan, a team lead who was supposed to be blocked on mobile was seen chatting with Claude on his phone through his work account. The Owner, who had restricted that team with a custom role, wanted to know how.

The team lead could manage roles. A mobile app restriction can be placed on a custom role on Enterprise plans, and anyone who can manage roles can remove that restriction, including one that applies to themselves.

Such a change leaves a record. Removing a role's restriction is recorded in the organization's audit logs and in the Compliance API, so the Owner can look there for `org_role_permission_removed` (audit log) or `rbac_role_permission_removed` (Compliance API). When she plans role-based mobile restrictions, she should check who among the restricted people is able to manage roles.